The monthly invoice for Claude Code at Viktor's twenty-person consultancy, which pays per token on an API plan, is far higher than he forecast. One developer mentions that she keeps a single conversation open all week for every client project.

Unexpectedly high Claude Code spend on an API or cloud-provider plan usually traces back to long sessions that were never cleared, or to Opus left as the default model. Viktor should share the two highest-impact habits:

- **Clear between unrelated tasks.** Stale context wastes tokens on every subsequent message. `/clear` starts fresh, and in the terminal `/clear <name>` names the session being left so that `/resume` can return to it.
- **Match the model to the job.** Start with Opus for most coding and other complex, multi-step work, and switch with `/model` to Sonnet, which costs less than Opus, for lighter, well-scoped tasks.